**`ccr_agent_proxy_credential_updated` versus `ccr_agent_proxy_credential_rotated`**

`ccr_agent_proxy_credential_updated` is the Claude Compliance API activity type for a settings change to a Claude Code agent proxy credential, which holds a secret the proxy injects into session requests. Only the display name and the allowed host patterns can be updated. `ccr_agent_proxy_credential_rotated` records replacement of the secret material, which only a rotation can do. The replacement keeps the same name, profile and allowed hosts under a new credential identifier, and everything that referenced the old credential now uses the replacement.